A skeptical scheduler asks what software could actually do if a caregiver cancelled in the middle of the night while the whole office slept.

Anthropic's case study on Zingage, an AI agent platform for home care built on Claude, gives a real example. At 1:45 AM, a caregiver at a private pay agency called to say she couldn't make her morning shift. Zingage's voice agent answered, recognized her, confirmed which shift was affected, and passed the details to its coordination system. Within minutes, Zingage had queried the electronic medical record (EMR), identified the patient's care requirements and begun outreach. It texted 23 caregivers and made AI-powered phone calls to qualified replacements. By 3:36 AM, a replacement was confirmed and assigned in the EMR, and shift notes were posted. The agency's team arrived to find the problem already solved.